NumbersGame Ramp, also written Numbers Game – Ramp, is a plugin listed on the Claude marketplace for accounting firms. Once it is added to Claude, a firm can read each client's Ramp business, including its bills, card transactions, reimbursements and vendors, alongside the books that the same client keeps in QuickBooks Online or Xero. Its marketplace tagline is "Read your clients' Ramp spend next to their books".